The **⋮** menu on the row of an unused Claude Tag setup link, the link through which a teammate submits a service's credential for Claude, has two actions. **Revoke link** revokes the link. **Copy link for another admin** copies it again, and it is offered only until the link expires. The menu is the same in both places an unused link can be listed: the **Access from** table on the service's connector page, and **Setup links waiting for a teammate** on the **Claude's connectors** tab.